# Care Gaps in Digitized Health Systems: The Texas Case Behind Qualified Health

A care gap opens when a patient qualifies for a proven treatment and does not receive it. Anthropic's case study on Qualified Health and the University of Texas System puts a number on this problem in one state. An estimated 4–6 million patients in Texas qualify for evidence-based interventions each year and are never identified. The consequences it lists are preventable deaths, avoidable complications and growing strain on the healthcare system. It also notes that almost every Texas county has some critical physician shortage.

Years of digitizing records did not make the data usable. Dr. Peter McCaffrey, Chief Digital and AI Officer at the University of Texas Medical Branch (UTMB), put it this way: "The problem we face is literally one of search, retrieval, and comprehension." He called that work "90% of what we do" and said it is where much of the workforce burns out and where most care gaps accumulate. In his view, people want and deserve a level of access to healthcare that the workforce can't realistically deliver without AI augmentation.

Heart failure shows how a gap forms. A newly diagnosed patient may be started on medications and dosages that do not align with the latest guidelines. A cardiology team, even one at the same hospital, may know those guidelines and still be unaware of whether new patients are receiving guideline-directed care, although such care improves mortality.

Qualified Health is a healthcare-native AI platform aimed at this kind of gap. It identifies patients who qualify for life-saving treatments and improved evidence-based management but who would otherwise go undetected. It works with the University of Texas System, one of the largest public university systems in the United States, whose health institutions serve patients across Texas.